**"Go adversarial" and "swap scenarios"**

"Go adversarial" and "swap scenarios" are two exercises that Anthropic's Agent SDK workshop (`anthropics/agent-sdk-workshop`) suggests for participants who finish a breakout early. Going adversarial means trying to make your agent give a wrong answer and then working out which prompt change would have prevented it. Swapping scenarios means copying another breakout's `data/` directory, the mock JSON that tools read, into your own and checking whether your prompt still holds up.